A support lead joins an incident thread in Slack while checkout errors are climbing. She has three plain questions: how bad is this, did the last fix do anything, and are orders flowing normally again?

The claude-tag-oncall plugin, a set of oncall skills for Claude Tag, has a chart shape for these questions. Its charts reference, `references/charts.md`, calls it the volume graph and defines it as one metric, the one the incident moved, plotted over time. The questions it is meant to answer are "how big is the incident", "did the fix help" and "is traffic back to normal".

For her checkout incident, that means a picture of the metric that moved, showing whether the volume changed and when. The reference fixes this shape so that every incident gets the same readable figure.